**Couldn't I just subtract token counts in Claude's `usage` object to see which message broke the cache?**

That arithmetic won't pinpoint it. A cache read can land only on a position where a previous request wrote a breakpoint, the marker that ends a cached prefix. When something in the prefix changes, `cache_read_input_tokens` doesn't stop at the changed byte. It collapses, often to zero. The `usage` fields therefore tell you that the prefix broke, but not where.

To localize the exact point, diff consecutive request payloads with the `cache_control` markers stripped, and find the first divergence in the overlapping region. Where the platform has it, cache diagnostics performs the comparison server-side once you opt in with a `diagnostics` object on every request.